**I heard Claude can only read abstracts from PubMed, so it's useless for methods questions. True?**

That is mistaken. The PubMed connector in Claude for Life Sciences lets Claude access both abstracts and full papers, drawing on millions of biomedical research articles and clinical studies. Methods questions are one of its intended uses, since Claude can use the papers to clarify experimental approaches. It can also identify key findings, help determine how novel or applicable a piece of work is, and surface specific papers that deserve a closer read on your part.